**The `ANTHROPIC_DEFAULT_*_MODEL` variables in Claude Code**

`ANTHROPIC_DEFAULT_SONNET_MODEL`, `ANTHROPIC_DEFAULT_OPUS_MODEL`, `ANTHROPIC_DEFAULT_HAIKU_MODEL` and `ANTHROPIC_DEFAULT_FABLE_MODEL` are Claude Code environment variables. They control what the `sonnet`, `opus`, `haiku` and `fable` aliases resolve to, in that order. An alias is a short name that selects a model without an exact version number. The variables also determine which version the account-type default uses. They can be placed in a settings `env` block:

```json
{
  "env": {
    "ANTHROPIC_DEFAULT_SONNET_MODEL": "claude-sonnet-5"
  }
}
```